**Q: What actually happens when I call `query()` in the Claude Agent SDK?**

The SDK starts a separate `claude` CLI process and communicates with it over stdio, meaning the process's standard input and output streams. In a containerized deployment the flow looks like this: a client sends a request to your app, your app's `query()` call spawns the `claude` subprocess inside the same container, and the subprocess does two things from there. It writes to the local disk, and it makes HTTPS calls to api.anthropic.com.

Your application code is the parent that supervises this subprocess, while the subprocess holds the shell, the working directory, and the session files.